The Data Note in the fictional Miller sample of `/pre-meeting` output, from Anthropic's Claude for Financial Advisors plugin, has four entries. "Sources and as-of" dates each input: CRM, portfolio platform, meeting notes, email, planning platform and portfolio analytics platform. "Analytics subject" says the subject was built from today's holdings and saved as *Miller — Pre-Meeting 2026-09-25*. "Figures computed on" gives $2.4M with nothing excluded. "Reference" names the assigned model 60/35/5, as of 2026-06-30. All of these values are illustrative.